**Our handoff has always been screenshots in a ticket. Now that we prototype in Claude Design, do engineers still have to rebuild from images?**

They don't. Claude Code is able to open a prototype created in Claude Design. The engineer then works from the real artboards (the individual screens on the design canvas) and the components placed in them, with no screenshot in between.

The route depends on where the design began. When it was made in a Claude Code session, stay in that session and ask Claude to build it. When it was made elsewhere, such as a conversation on the web or in the desktop app, give the engineer edit access; they paste the design's link into Claude Code inside the repository and ask Claude to implement it.